A marina's booking system has no Anthropic SDK in it, only a low-code workflow tool with a generic "HTTP request" block. Each night an agent reconciles berth reservations, and the operator wants a follow-up block that lists only the files belonging to that night's run. Her other file requests send no opt-in header, so she copied one of them as a starting point.

The copy needs one more header. The nightly run is a session of Claude Managed Agents, which is in beta, and listing files filtered by `scope_id`, set to the session's ID, is a session-scoped file listing. On raw HTTP that request must send:

```
anthropic-beta: managed-agents-2026-04-01
```

Her other file blocks can stay as they are, because the Files API is out of beta and needs no beta header. The requirement comes from the `scope_id` filter.